# Code review: adapting the scheduled reviewer

**Change under review.** A teammate adapted the Claude Cookbook's scheduled repository reviewer, a read-only agent built on the Python Claude Agent SDK. The change adds a per-finding severity field to the schema in the recipe's notebook, swaps the `MODEL` alias in the companion script `scheduled_review.py`, and rewrites the follow-up options as follows:

```python
options = ClaudeAgentOptions(
    resume=previous_session_id,
    permission_mode="dontAsk",
)
```

**Blocking: the bounds are gone.** This job runs unattended, so its limits have to be explicit. `tools` and `allowed_tools` determine what exists and what runs unprompted, and `max_turns` with `max_budget_usd` cap the loop and the spend. Restore all four, so that a bad run stays within limits we selected.

**Blocking: severity was added in one place only.** Adding a field our alerts need is the right move, and the reply is validated against whatever the `output_format` schema declares. However, `scheduled_review.py` has its own copy of the schemas and readers. Customizing one copy means updating the other, so the script needs the same edit as the notebook.

**Question: why the new model?** Swapping `MODEL` trades cost against capability. The pin exists to keep that change deliberate, so please state the reason in the description.

**Suggestion: set `effort`.** If the swap was meant to save money, the `effort` option is another cost lever. For agents that only read files, like this one, `"low"` is the recommended value.

**Nit: the savings claim.** The description quotes `cost_usd` from a single run as the amount billed. That figure in the summary line is a client-side estimate and not billing data. Watch it over a few cycles before settling on budget ceilings.